**Q: I usually crank effort to the max and work backwards only if users complain about speed. Is there a better method for picking an effort level?**

Yes: begin at the model's default. Effort on the Claude API sets how many tokens the model spends on thinking, text and tool calls, and defaults vary by model and generation (Opus 5.5 defaults to medium). From the default, step down until your eval shows accuracy slipping. Raise effort only when the accuracy gain justifies the extra wait. In the Claude Cookbook's latency eval (November 2, 2026), high effort on Opus 5.5 added 7% to median latency without a significant accuracy change. One caution: a lower effort can pass every eval task and still fail a harder request later.